**When the client runs a custom tool and returns its result**

Running the tool and then sending `user.custom_tool_result` are the two things a client does for a permitted Managed Agents custom tool call. The tool in question is one declared under `tools.custom` in the Anthropic Terraform provider's `anthropic_beta_agent` resource, where the server evaluates its `permission_policy` for every call. This sequence is the client's response when the server's decision is allow.